Searching for companies and contacts from Claude, and enriching them with additional data, is handled by five tools: `search_companies`, `enrich_company` and `enrich_company_signals` on the company side, with `search_contacts` and `enrich_contact` on the contact side. They are part of a set of 21 tools that belongs to the ZoomInfo connector in the Claude marketplace.